While proofreading a board paper assembled from several old files, a corporate secretary notices that the approval clauses begin in three different ways. She wonders which opening a drafting assistant would pick.

The `/written-consent` skill in the corporate-legal plugin of Anthropic's claude-for-legal repository does not prescribe one phrase for every company. Its drafting notes tell Claude to match the house language exactly, and they list the variants at issue: "RESOLVED, THAT" versus "BE IT RESOLVED" versus "RESOLVED". Claude is to use whatever appears in the precedent (the prior consent chosen as a base) or in the seed documents (sample consents that supply the format). A second rule applies within the document: "Do not switch formats within a consent." If her company's precedent uses "RESOLVED, THAT", the skill calls for that form to be kept throughout the draft.